Before each sales call, a rep clicks a button and a Claude agent assembles a briefing on the prospect. The briefings are thorough, but they often arrive after the call has started, and a slightly thinner one delivered on time would be more useful.

The lever on Claude Platform for finishing agent runs sooner is an elapsed-time clock. It has two parts: tell the model that time matters, and show it the elapsed time.

In Anthropic's tests, runs took 7% to 47% less time this way, at the cost of a few points of score. That makes it a tradeoff and not a free win. The numbers are Anthropic-internal and directional, so the developer should compare both the duration and the quality of the briefings with and without the clock.